The DataGrail plugin in the Claude marketplace lists five tools for privacy requests and tickets among its 24 tools:

- `get_privacy_request_center`
- `get_request_policies`
- `search_tickets`
- `search_opt_outs`
- `get_ticket_activity_log`

Three of these names start with `get_` and two start with `search_`. DataGrail's listing also mentions tickets in its description, naming the syncing of ticket status information into other project tools as a task that the plugin can automate.